One million input tokens can cost either ten cents or fifty cents on the same model, depending on how they are packaged. Sent as twenty prompts of 50,000 tokens each, they come to $0.10. Sent as five prompts of 200,000 tokens each, they come to $0.50. This follows from the input pricing of Claude Haiku 5.5: $0.10 per million tokens when a prompt is up to 100,000 tokens, and $0.50 per million when it is longer.